**Server Cards are advisory in MCP Inspector v2**

A Server Card describes an MCP server separately from the live connection, and MCP Inspector v2 treats it as advisory. Where card and connection disagree, the live value wins and the difference is shown. Cards on plain HTTP or private hosts are allowed. The card's `extensionsInfo`, however, is used only when the card came over HTTPS from the remote URL's own origin with no cross-origin redirect, and inline catalog entries never qualify. Anything else is shown as untrusted and never acted on. A card reached through a redirect names every origin it passed through.